"Did Reconstruction succeed or fail — and for whom?" suits grades 9–12, while "Why do people move to new places?" suits K–2. Both are sample compelling questions from the `k12-lesson-plan-creation` skill in anthropics/k12-teacher-skills, which has Claude write such a question whenever a social studies teacher supplies none. The skill rules out factual lookups and yes/no prompts. It asks for something students can truly contest, feel matters in civic or human terms, answer with historical evidence, and handle at their grade band.